No matter which of the four participation options an airline's platform engineer sends, one Slack channel rejects it with `400`, while the same payloads succeed elsewhere.

The channel may be one that can't hold the setting at all. In the Claude Tag API (Claude Enterprise only, beta header `experimental-claude-tag-2026-10-21`), some channels can't store any `reply_mode`, the setting for how Claude takes part in a channel. This group can include a channel stored under an Enterprise Grid's ID. A request that sends such a channel any value other than `null` returns `400`, so switching from `mention_only` to `automatic` doesn't help.

These channels keep the mode that people choose in Slack. The engineer should leave `reply_mode` out of requests for this channel, which is possible because each setting is optional in a request, and ask someone to pick the mode in Slack.